**Q: I've been told I can pick Component View or Client View on any platform with the Zoom Meeting SDK, iPhone included. Is that right?**

No, not according to the Embed Meetings guide in the Zoom plugin from Anthropic's knowledge-work-plugins repository. Its platform table lists Component View and Client View only for the web. Component View gives you extractable, customizable UI elements, and Client View gives you the full-page Zoom meeting experience.

For the other platforms, the guide lists a single option. iOS uses a Native SDK, Android uses a Native SDK, and Desktop uses a Native SDK as well. An iPhone app would therefore go through the iOS Native SDK, and the guide points mobile developers to separate Meeting SDK material for iOS and Android.